`urlsplit(page).scheme` decides whether an approval may be remembered in Anthropic's example Python `confirm` callable for the browser toolset (beta). A tab whose URL is missing, or whose scheme is anything other than `http` or `https`, has no web origin:

```python
from urllib.parse import urlsplit

page = context.tab_url
if page is None or urlsplit(page).scheme not in ("http", "https"):
    return ask_user(question)  # no web origin: ask every time
```

The early return skips the cache of approvals. Each gated call (`javascript_exec` or `file_upload`) on such a tab goes to `ask_user()`, your own prompt function.